**Getting a 400 when downloading your own upload**

A dataset that you uploaded to the Files API can't be retrieved again by download, while a chart that the code execution tool generated from it can. Only outputs of skills or the code execution tool are available for download. Calling `client.files.download(file_id)` in the Python SDK with the ID of an uploaded file ends in the 400 Not downloadable error, because the metadata of uploads carries `"downloadable": false`.